A reviewer sees two old Claude model names in a pull request and cannot tell whether both need the same urgency. The `model-check` command in anthropics/claude-cookbooks sorts older models into two kinds and tells Claude to say which kind it found.

A superseded model is still served, though a newer model exists in the same family. A retired or deprecated model is one that the model-deprecations page lists as Retired or Deprecated.

The label decides the advice. For a superseded model Claude recommends an update, unless the file pins it for a documented reason. For a retired or deprecated model Claude flags a must-fix, because requests to it fail now or will fail after the retirement date. With the label in the comment, the reviewer knows which name blocks working code and which is only behind.